**Side by side: Claude Files API requests with and without `files-api-2025-04-14` (PHP)**

The string `files-api-2025-04-14` is the beta header that older Files API code sends. The Files API has since left beta, and the Anthropic PHP SDK offers `$client->files`, which is called with no header from version 0.43.0 onward. An application that still sends the header differs from one that does not, most visibly in `expiresAt`, the value that reports when a file expires.

| | Request sends `files-api-2025-04-14` | `$client->files`, no beta header |
|---|---|---|
| Where it appears | Older code from the beta period | Current code, SDK 0.43.0 or later |
| File with an expiry | `expiresAt` is returned | `expiresAt` is returned |
| File without an expiry | `expiresAt` is not returned | `expiresAt` is `null` |

The last row gives a practical reason to drop the header. Without it, a file that never expires says so with an explicit `null`.

Because `null` is a normal value, code that formats the date uses PHP's null-safe operator `?->`. Here `$temporary` is the object returned by `$client->files->upload()`:

```php
echo $temporary->expiresAt?->format(DATE_ATOM), "\n";
```

For a file with an expiry, the line prints the timestamp. For a file without one, the `format()` call is skipped and only the newline is printed.

A team that moves older code should confirm the installed SDK version first, since calling `$client->files` depends on having 0.43.0 or later.